`bundle_attachment_not_supported` carries one of two messages in the Claude Tag API (beta, Claude Enterprise organizations only). The longer one says that the bundle is edited in claude.ai and gives examples of attachments that the API doesn't support editing: the organization, an environment, a member's account, a project, a member's one-to-one chat with Claude, or an Enterprise Grid as a whole. The shorter one, where braces mark the varying part, is:

```text
bundle_id: the bundle has an attachment this API doesn't support editing; its {plugins or credentials} are edited in claude.ai
```

The status is `400`, and the Bundle's credentials can still be deleted with the API.